Before launch day, a developer at a furniture maker worries that creating a product-spec plugin from a script will push it to every employee at once. He plans to run the upload at midnight to limit the surprise.

The schedule is probably unnecessary. In the Plugins API for Claude Enterprise organizations, serving a version and making a plugin available to members are separate things. The first build uploaded with `POST /v1/organizations/plugins` becomes the served version, but who can use the plugin depends on its installation setting. A plugin created through the API inherits its marketplace's default, which is `not_available` unless someone has set one.

That exception is worth checking, because a default that someone has set applies to the new plugin too. To open access on purpose, use `POST /v1/organizations/plugins/{plugin_id}/installation_settings/{target}` for the whole organization or for one group, with an Enterprise Admin API key that has `write:plugins`.